Where is the project ID hiding? A developer of a poetry-workshop feedback app searched the reply text from `claude-opus-5-6` for a hint about which area of her Claude Platform account handled the call, and found none.

The ID of the workspace, the subdivision of the organization where the request ran, is in an HTTP response header named `anthropic-workspace-id`. In the Python SDK, `with_raw_response` gives access to the headers of a Messages API call:

```python
import anthropic

client = anthropic.Anthropic()

response = client.messages.with_raw_response.create(
    model="claude-opus-5-6",
    max_tokens=1024,
    messages=[{"role": "user", "content": "Comment on the meter of my haiku."}],
)
workspace_id = response.headers.get("anthropic-workspace-id")
print(f"Workspace ID: {workspace_id}")
```

The printed value looks like `wrkspc_01JwQvzr7rXLA5AGx3HKfFUJ`. Before running the script, she sets `ANTHROPIC_API_KEY` to a key scoped to a single workspace. An Admin API key is the wrong credential for this example.